A franchise software vendor has 1,400 coffee shops on its books. The design doc gives every shop its own recurring agent job, which writes a supply order before opening time.

The recurring job maps to a scheduled deployment in Claude Managed Agents, a beta feature that lets an agent start sessions on a cron schedule and is managed through the Deployments API. The count is the problem: each organization can have a maximum of 1,000 scheduled deployments, and one per shop would put the vendor 400 over. Organizations that need more should contact Anthropic support. The developer's step, before rolling out a design with one deployment per shop, is to ask Anthropic support about going beyond 1,000.